Claude Haiku 5.5 supports data residency, so `inference_geo` can control where its inference runs. Through the Messages API, support covers the Claude API, Claude Platform on AWS and Claude Models on Google Cloud (Anthropic managed). Through Claude Managed Agents, it covers the Claude API and Claude Platform on AWS. The Anthropic-managed Google Cloud platform lists no Managed Agents support for the feature. Haiku 5.5 is the only Haiku model on these lists.